Priya runs campaign operations at a mid-sized retailer. Her team already works in Claude every day, and she has heard that Adobe offers something that plugs into it for customer experience work. She wants to know what it is called and where to find it so she can point her colleagues to the right place.

The plugin she is looking for is Adobe CX Enterprise Coworker. It is listed in the Claude marketplace at claude.com/marketplace/plugins/adobe-marketing-agent, where it carries the tagline "Drive CX Workflows" (CX stands for customer experience). The address ends in adobe-marketing-agent, which differs from the display name, so Priya should search for either form. The listing page has an "Add to Claude" link, which opens in a new tab, and that link is how the plugin is added to Claude.